Kofi checks his HR policy bot by exact string match against reference answers. Good replies fail because they use bullet points or add a helpful sentence, so his score looks far worse than the bot deserves.

A model acting as judge can grade on substance. In the recorded end-to-end evaluation of the Claude Cookbook guide on retrieval augmented generation (published July 2, 2024), Claude 3.5 Sonnet compared each Generated Answer with a reference Correct Answer. It typically marked an answer correct despite different wording or formatting, extra non-contradictory detail, or an omitted supplementary detail, provided nothing contradicted the Correct Answer and no critical information was missing.

One bulleted answer on file size limits passed, as did an answer about `voyage-code-2` that skipped a minor point. The leniency had limits: Claude 3.5 Sonnet failed one answer that mixed correct content with unverified claims.